**How do I verify a second EFS workspace that shares a bucket?**

*We already have one Claude Platform workspace on Enterprise Frontier Safeguards, and I pointed a second one at the same bucket. Fresh objects keep arriving under `slab/`, so can I count the new workspace as verified?*

You can't draw that conclusion. The usual check for Enterprise Frontier Safeguards (EFS, in beta) is to send test requests and look for new objects under `slab/` or `safeguards-data/slab/` in the **Sealed Safety Data storage** bucket. When another workspace already sends data to that bucket, new objects don't show that the bucket selection took effect for the workspace you just configured.

In this situation, ask your Anthropic account team before you send real traffic to the second workspace.